A note-taking app serves some customers through Claude Platform on AWS and others through Claude Models on Google Cloud (Anthropic managed). Its developer copied a sample for listing the cases that Anthropic sends and noticed that it points at `https://api.anthropic.com` with Claude API credentials.

Samples for the beta Safety Cases API are written that way, and on both cloud platforms they have to be adapted. Each copy gets the platform's own credentials and base URL: AWS credentials with any region's base URL on AWS, and Google Cloud credentials with the base URL without the workspace on Google Cloud.

The check afterward is the same on both: list Safety Cases. A 200 response means that the caller can list them. An empty list still counts as success, so the developer looks at the status code, not the number of cases.